Chen, an on-call analyst, is staring at hundreds of Claude Cowork log lines from one busy afternoon. He wants to isolate what happened after a colleague asked for a quarterly summary, and sorting by timestamp mixes in that colleague's other requests.

OpenTelemetry monitoring for Claude Cowork, available on Team and Enterprise plans, gives him a better key. Every event triggered by a single user prompt shares the same `prompt.id` attribute. Chen finds one event from the request, copies its `prompt.id` value, and filters his log tool on it. What remains is everything Claude did in response to that one input, such as tool calls, approval decisions, and API requests. Whether the prompt's wording is visible depends on content capture: the text is present only when capture includes user prompts.